The artifact named `anthropic-java-aws` adds Claude Platform on AWS support to a project that uses the Anthropic Java SDK. It should not be confused with `anthropic-java-bedrock`, a separate artifact that matches Bedrock. It goes into the Maven or Gradle build alongside the base `anthropic-java` dependency and carries the same version, so a build on `anthropic-java` 3.24.0 uses 3.24.0 for `anthropic-java-aws` too.